Switching headers in the middle of paging through Agent Skill versions does not work, because cursors issued by one shape of the Claude Skills API are invalid on the other. Order changes too: oldest first in the beta, newest first in the current API. Current list calls return 20 items by default, accept a `limit` as low as 1 and as high as 1,000, and respond with `{ data, next_page }`. The additional `has_more` field shows up only with the `skills-2025-10-02` header.